# Design note: rolling out the security-guidance plugin across an engineering organization

**Goal.** Every developer who uses Claude Code gets in-session security review of Claude's code changes, guided by one shared set of rules.

**Eligibility and cost.** All plans include access to the security-guidance plugin. Its per-edit pattern check involves no model call and is free. The end-of-turn review and the commit review each consume extra model usage, counted like any other Claude request, so we should plan for it.

**Enablement.** We enable the plugin through managed settings. When it is enabled that way, `/plugin` refuses **Disable plugin** and **Uninstall**. This differs from a personal user-scope install, which a developer pauses or removes with these commands:

```text
/plugin disable security-guidance@claude-plugins-official
/plugin uninstall security-guidance@claude-plugins-official
```

**Rule distribution.** Organization-wide rules travel through device management. We push the user-scope files, `claude-security-guidance.md` (plain-language guidance for the model-backed reviews) and `security-patterns.yaml` (string-match rules for the per-edit check), to `~/.claude/` on each machine. Machines where PyYAML cannot be imported ignore the YAML file, so they need `security-patterns.json`.

**Size budget.** The plugin concatenates the user, project and project-local files, loading whichever exist. Guidance has a combined ceiling of 8 KB, so a long organization file leaves less space for each repository's own rules. We will hold the central file to a few kilobytes.

**Limits.** Guidance informs the reviewer and does not block writes or commits. Hard enforcement needs a hook that blocks the edit or a CI check.

**Pull requests.** The plugin reduces what reaches a pull request, and Code Review covers that stage. It requires a Team or Enterprise plan and provides multi-agent correctness and security review with full codebase context.